**`verifyWebhook` in the Zoom plugin's event plane example**

`verifyWebhook`, a TypeScript example in the partner-built Zoom plugin (anthropics/knowledge-work-plugins), checks a Zoom webhook's signature. Here `ts` comes from the `x-zm-request-timestamp` header and `sig` from `x-zm-signature`. Timestamps more than 300 seconds from now are rejected to reduce replay risk; otherwise an HMAC-SHA256 digest prefixed with `v0=` must equal the signature.

```ts
export function verifyWebhook(rawBody: string, ts: string, sig: string, secret: string): boolean {
  // reject stale requests to reduce replay risk
  const nowSec = Math.floor(Date.now() / 1000);
  const tsSec = Number(ts || 0);
  if (!Number.isFinite(tsSec) || Math.abs(nowSec - tsSec) > 300) return false;

  const msg = `v0:${ts}:${rawBody}`;
  const expected = `v0=${crypto.createHmac('sha256', secret).update(msg).digest('hex')}`;
  return sig === expected;
}
```